`subscription_started` is an activity type in the Claude Compliance API feed, returned by `GET /v1/compliance/activities` as a `SubscriptionStarted` object. It records that a new subscription was created, either Team or Enterprise. Its optional, nullable fields include `plan_type` (the type of subscription started, for example team or enterprise), `seat_count` (the number of seats purchased) and `billing_interval`.